After lunch, a data platform engineer returns to find a new folder full of files and no idea which to open first. She ran the attack surface analysis of the Claude Security plugin for Claude Code, which writes the same report files as a scan into `CLAUDE-SECURITY-<timestamp>/`, in the folder where Claude Code was started.

The file to read is `CLAUDE-SECURITY-RESULTS.md`. It reads either `verified` or `unverified`, and an `unverified` report says why. Its Coverage section says what each stage left out, which tells her where the analysis did not look. For more detail, each stage has its own folder holding that stage's report, full lists and evidence, so she can move from the main results file to the material behind any stage.